# Timeline: the clocks that run during Zoom OAuth

The zoom-oauth skill of the Zoom plugin, published in anthropics/knowledge-work-plugins, claims that 99% of Zoom OAuth issues come from misunderstanding the token lifecycle. It names three parts of that lifecycle: expiration, refresh token rotation and revocation. Ordered from the shortest interval to the longest-lived effects, the skill's timing rules look like this.

**Usually every 5 seconds (Device Flow only).** A device without a browser obtains authorization by polling. It should poll at whatever interval `/devicecode` returns, which is usually 5 seconds, and be ready for the responses `authorization_pending`, `slow_down` and `expired_token`.

**Within 5 minutes.** An authorization code, the short-lived value an app trades for a token, expires after 5 minutes. The skill advises exchanging it right away and never caching it.

**After 1 hour.** Tokens expire after one hour, and the skill says this holds for all flows.

**At each refresh.** A refresh token is the credential used to obtain a fresh token. Every refresh returns a new refresh token, and the old one stops being valid. The app must save the replacement. If it does not, Zoom responds with error 4735, meaning the refresh token is invalid.

**At revocation.** Revoking invalidates all tokens, as the skill describes it.

The skill's `concepts/token-lifecycle.md` guide covers expiration, refresh and revocation, and `examples/token-refresh.md` shows an auto-refresh middleware pattern.